Did the MCP call pass its permission check, get held for approval, or get refused? In Claude Managed Agents the answer sits on the call's own event. An `agent.mcp_tool_use` event has a top-level string set to `"allow"`, `"ask"` or `"deny"`, and `agent.tool_use` and `agent.custom_tool_use` events use the same string, although some custom tool events lack it. It appears under every permission policy, so you don't need `auto` to get it. The field to read is `evaluated_permission`.